# Customer-held encryption keys in Enterprise Frontier Safeguards

Enterprise Frontier Safeguards (EFS), in beta on Claude Platform, lets a company that serves its own customers with Claude (the platform company) store one customer's data in a bucket that the customer holds. That customer can also hold an encryption key, although this step is optional. The key is distinct from the bucket's key, and it covers only data that is written once it has taken effect. Anything written earlier is outside its protection.

The work is divided between two parties. The customer creates a new key in their own cloud account, using AWS KMS, Google Cloud KMS or Azure Key Vault, and sends the details to the platform company. The platform company then registers the key with Anthropic, which uses it to encrypt certain data at rest.

Ownership matters in this arrangement because the owner of the key controls the encryption of the customer's data, and Anthropic performs no ownership check. Verification falls to the platform company. Before adding a key, it confirms that the AWS account, Google Cloud project or Azure tenant in the returned values really belongs to the customer, relying on its own records or on a contact it already trusts.

The last stage cannot be reversed. Once a key is attached to the workspace linked to that customer, the attachment is permanent. Anthropic's record of the key can't be deleted, and that remains so after the workspace is archived and the customer's user profile is deleted. During the beta, the platform company talks to its Anthropic account team before it registers a customer's key.